**How expensive is YUV conversion per frame with Zoom's Raw Data Pipe at 720p, and how do I cope?**

The Windows Video SDK guide in the partner-built Zoom plugin, part of Anthropic's knowledge-work-plugins repository, estimates about 5-10 ms per frame at 720p. That cost arises because the Raw Data Pipe gives you YUV420 frames that your own code converts to RGB before drawing. The guide offers two pieces of advice: consider pre-allocated buffers for memory, and move the conversion off the UI thread. It also says to expect some frame drops at high resolutions.